**What a dedicated GitLab service account does for Claude Tag**

A dedicated service account is a GitLab identity used only by Claude. With it, everything Claude Tag does in GitLab is attributed to a single identity that the organization controls. The account reaches the groups and projects it has been made a member of, granted the same way as for a person. Admins can revoke the account or change its scope at any time, and nobody else's access is affected.